Organization Admin is the role required to set up customer-managed encryption keys (CMEK) on Claude Platform. CMEK lets Anthropic encrypt certain data at rest with a key that the organization created in its own AWS KMS, Google Cloud KMS, or Azure Key Vault. Claude Platform also allows the encryption key to be added and attached with the Admin API. Once attached, the key can't be removed or replaced.